Five dollars is `"500"` and twenty-five dollars is `"2500"` in a Claude Managed Agents (beta) session budget. The figure is in cents and is written in quotes as a string, with the currency supplied next to it. A developer who types `"25"` intending $25 has specified 25 cents. In C#, these values fill the `Amount` and `Currency` fields of `MaxListCost`, set at session creation because a budget can't be added afterward:

```csharp
Budget = new() { MaxListCost = new() { Amount = "2500", Currency = "USD" } },
```